Writing your own fallback, meaning application code that catches `stop_reason: "refusal"` from the Claude API and resends the request to another model, fits two situations. The first is a need for custom logic around the retry. The second is a model that offers no server-side fallback, and Claude Haiku 5.5 (`claude-haiku-5-5`) is such a model. In either case, your code detects the refusal, picks the next model, sends the request again, and keeps the conversation on the model that answered.